**Q: I'm writing my first MCP server and it exposes a few thousand resources. Do I have to send all of them back in one giant response when a client asks for the list?**

No. The Model Context Protocol (MCP) supports pagination for list operations that may return large result sets, such as `resources/list`. With pagination, your server yields the results in smaller chunks rather than all at once. It returns one page of resources together with a `nextCursor` token when more remain, and the client asks for the following page by sending that token back. Your server decides how many items go in each page.